The prep-me component belongs to Meeting Memory by Grain, a plugin in the Claude marketplace. It prepares the user for an upcoming conversation, and it uses Grain meeting history to do so. The plugin's listing says prep-me is meant for when the user asks for prep or a briefing on a meeting, a person or an account.